A product manager hears that his company, which runs Claude Desktop in third-party mode, will begin removing idle chats and tasks next week. He pins a dozen old conversations and assumes they are now safe, and that the cleanup will take months to begin.

Both assumptions are wrong. Once an administrator sets `chatSessionRetentionDays` (for chats) or `taskSessionRetentionDays` (for tasks), deletion can start soon after the app gets the period. Pinned sessions are deleted along with the rest.

These keys, available since version 1.52386.0, count days without activity. Opening a session or a project counts as use, so he can open the conversations he still needs before the setting arrives and again within each period. Older versions of the app are the exception, because opening does not count as use there. Projects and memory stay in any case.